When an agent in Claude Managed Agents uses dynamic workflows, it runs many agents in phases as a background job, such as working through hundreds of documents. Runs of this kind have their own family of events. An application developer looking for the events that concern a background workflow run should look for names that share one prefix, written as `workflow_run.*`.